Discarding results where `workspace_id` is `null` would drop real Claude usage and spending from a per-workspace summary. In Claude Platform's legacy Usage and Cost API, supported for Claude Console organizations, that `null` has a specific meaning for both token usage and costs. It marks what was attributed to the organization's default workspace, so an export can label those results accordingly.